While exploring the settings menu in Claude Code, a student named Lucas flipped an option to see what it did, then pressed Escape to back out. He assumed that cancelled the change, and was surprised to find it still in effect.

That is how the `Settings` keybinding context works. It reuses two actions from other contexts and gives them Settings-specific behavior. `select:accept`, bound to Enter and Space, changes the selected setting or opens its submenu. `confirm:no`, bound to Escape, closes the panel. Although `confirm:no` comes from the `Confirmation` context used for permission and confirmation dialogs, it declines nothing here: each setting is applied the moment it is changed, so Escape closes the panel with the changes already saved.

To reverse his experiment, Lucas reopens the settings menu, selects the same setting, and changes it back with Enter or Space before pressing Escape.